OAuth authentication in the beta MCP connector relies on Bearer tokens. For a Model Context Protocol (MCP) server that requires one, a Messages API request places the token in `authorization_token`, a string field of that server's `mcp_servers` entry. The field is optional.

```json
{
  "type": "url",
  "url": "https://example-server.modelcontextprotocol.io/sse",
  "name": "example-mcp",
  "authorization_token": "YOUR_TOKEN"
}
```